# Decision guide: which product values to expect from organization analytics

The Claude API's beta organization analytics rows can carry a `product` field that names the product behind the row's activity. Its values are the canonical Cost & Usage product names: `chat`, `claude_code`, `cowork`, `office_agent` and `chat_cowork_unified`. The last one stands for Chat and Cowork unified, which is Cowork's features inside claude.ai chat. Which values can occur depends on the endpoint.

**If you want plugin use by product,** call `GET /v1/organizations/analytics/plugins` with `group_by[]=product`. The field appears only when the request groups that way. Expect three values, `cowork`, `claude_code` and `chat_cowork_unified`, since no other surface has plugin attribution.

**If you want plugin use under Chat and Cowork unified,** also read `chat_cowork_unified_metrics` on the `/plugins` rows. It reports use recorded while members had that experience turned on. The object is omitted where Chat and Cowork unified is not available, and a count inside it is null in date-range mode where it cannot be computed.

**If you want artifacts by product,** use `/artifacts`. Four values occur there, `chat`, `claude_code`, `cowork` and `chat_cowork_unified`, because those surfaces create artifacts.

**If you want chat projects by product,** the split is unavailable. `/apps/chat/projects` does not support the product dimension and rejects a `product` entry in either `group_by[]` or `filter[]`.

**If you meet an `office_agent` row,** look in its `office_metrics` for the per-surface breakdown. Such rows occur on neither `/plugins` nor `/artifacts`.